**Q: What should I test in the part of my agent loop that runs immediately after tool results go back to Claude Opus 5.6?**

Two behaviors show up at that spot.

First, system messages. If you place one right after tool results, Claude Opus 5.6 might ignore text in it such as a decision or a handoff note. Open the message with a line that introduces the text, then give the text itself.

Second, responses without text. When Claude Opus 5.6 answers through a tool, for example one that messages the user, its response to that tool's result might contain no `text` block. Have your code confirm that the block exists before reading it, and add a test case in which the block is missing.